**Q: I'm porting the MCP types by hand and reached `InputResponseRequestParams`. I made every field optional. Is that accurate?**

One field must stay required. In the Model Context Protocol (MCP) 2026-07-28 schema, this request params type is:

```ts
interface InputResponseRequestParams {
  _meta: RequestMetaObject;
  inputResponses?: InputResponses;
  requestState?: string;
}
```

`_meta` is required, has the type `RequestMetaObject`, and is inherited from `RequestParams`. A `_meta` field is where MCP clients and servers attach additional metadata to their interactions. The other two fields are optional: `inputResponses`, of type `InputResponses`, and `requestState`, a string. Your port should accept a value that omits both optional fields, but not one that omits `_meta`.